**A ported review script fails on AWS**

A developer at a legal-drafting software company adapts a colleague's script for fetching flagged conversations. The original was written for Claude Platform and sometimes sets a header naming a user profile. Against the company's Claude Platform on AWS deployment, every read carrying that header fails.

The Safety Cases API (beta) lets an organization read the flagged messages listed in the Safety Cases that Anthropic sends it. On Claude Platform on AWS, and equally on Claude Models on Google Cloud (Anthropic managed), the `anthropic-user-profile-id` header has to be left out of every message read. A read that includes it fails.

The header couldn't help there anyway, because those two platforms can't read a message sent with a user profile through this API. The developer should delete the header logic from the ported script, and get user-profile messages from their Transcript files in the workspace's Case bucket, if it has one.